**A ported size predictor that is sometimes one pixel off**

Imagine a Python routine for predicting Claude's resized image dimensions that has been rewritten in another language, with a rounding function that pushes halves upward. For a computed height of 400.5 the rewrite produces 401, while the Claude API arrives at 400. Only exact halves expose the difference. The API moves them to the even neighbor, so 401.5 becomes 402 and 400.5 becomes 400. That behavior is what Python's `round()` provides, and a port needs to keep it.